Inside a greeting card company's copywriting tool is a hand-kept list named "models allowed for overnight jobs." It holds two entries. A writer wants to try `claude-sonnet-5-6` on 5,000 birthday verses, and the tool refuses because nobody has checked whether that model qualifies.

The overnight jobs run on the Message Batches API, which handles Messages requests asynchronously at a 50 percent discount. Batch processing is available on every Claude model, so the list guards against nothing. `claude-sonnet-5-6` qualifies, as do `claude-opus-5-5`, `claude-fable-5-2` and `claude-haiku-5-5`. The developer can delete the list and set `model` in each request's `params` to the writer's choice.

One model-specific limit concerns very long outputs. On Claude Opus 5.6 and Claude Sonnet 5.6, a batch request for more than 128,000 output tokens fails even with the `output-300k-2026-03-24` beta header. Birthday verses come nowhere near that.